Where should the yes-or-no check live for a C# tool such as `send_email`? With the beta tool runner in Anthropic's C# SDK, it lives in the tool's `Run` method, which returns a "user declined" result to Claude instead of doing the work. Placing the check in the runner loop fails, because answering the call yourself from there (a take-over) leaves the function running in C#. The method involved is `runner.PushMessages(...)`, and it does not prevent execution. Writing a manual agentic loop is the recommended option for human approval on the Claude API.